Thousands of resale listings get tagged each hour at a secondhand-clothing marketplace, some by Claude Haiku 5.5 and some by Claude Sonnet 5. For ambiguous batches the developer wants one guiding model that both can call on.

With the Claude API's advisor tool (beta, header `advisor-tool-2026-03-01`), an executor model consults an advisor model mid-generation. Haiku 5.5, meant for high-volume, latency-sensitive tasks such as classification, extraction and routing, shares its advisor options with Sonnet 5. Both accept Mythos and Fable 5.2, 5.1 and 5; Opus 5.6, 5.5, 5, 4.8 and 4.7; Sonnet 5.6, 5.5 and 5; and Haiku 5.5 (`claude-haiku-5-5`). Opus 4.6 and Sonnet 4.6 are not accepted, and an invalid pair returns a `400 invalid_request_error`.

One Python definition serves Messages API requests on either executor:

```python
tools = [
    {
        "type": "advisor_20260301",
        "name": "advisor",
        "model": "claude-opus-4-7",
    }
]
```